Two percentages, 92.35% followed by 15.3%, are applied to annualized net profit to estimate self-employment tax, abbreviated SE tax. The base is the annualized figure, not the year-to-date profit alone. The deductible half of the SE tax is then shown next to the result. This calculation makes up the third section of the quarterly estimated tax summary, a document labeled for accountant review, in tax-season-organizer, a skill in Anthropic's Small Business plugin.